**Handoff Memo: Grading Work to Finish Before Round 1**

You are taking over the hill-climb of our Claude-powered code-fixing agent: repeated rounds of editing the agent and rerunning a fixed eval. The baseline has run and its transcripts are stored. Four grading tasks remain.

**Sample the bottom of the score list.** Pick a handful of the lowest-scoring cases and put three things side by side for each: what the model actually output, how the judge reasoned, and the expected value. Decide whether the grade was fair and whether the ground truth is right.

**Repair anything wrong, then re-grade in place.** A bad rubric or bad expected value is a measurement error, and if it stays, each round will hunt for a harness fix that addresses nothing real. Correct the rubric or ground truth and run the judge again over the stored transcripts. The model does not need to be re-run.

**Account for all the zeros.** Sampling is not enough here. Open the runner's failure record (the per-case error field or the errors sidecar) and label every zero-scoring case as a harness error or a grader verdict. Drop the harness errors from the scored denominator.

**Inspect the graders our gates rely on.** Each must read the artifact the agent really writes. Each must also be sealed inside its fixture, the controlled setup for the case, so that outside conditions cannot flip the verdict. Look for dependence on the state of the host repo, on pre-seeded files, or on the wall clock. A grader that escapes its fixture reports on the environment instead of the agent.

Start round 1 once all four are done.